**Skipping a step and still being right**

A Claude agent omits an intermediate step that the eval's author had in mind, yet finishes with a correct, well-grounded answer. If the scoring function marks this as a failure, it is checking the route. The same flaw appears when specific wording or a fixed tool-call order is required. Whether the scorer is an exact match, a unit test, an end-state check or an LLM judge, the fix is the rule of grading outcomes, not paths.